Months can be added to an agent's path to production when organizational delays pile up. They arise because the things an agent project requires, including expert knowledge, production data and access to internal systems, are often in the hands of another team. Asking for these dependencies early speeds up the development life cycle, according to Anthropic, which makes the case in its article "Don't let infrastructure slow down your agent build."